**Anatomy of a customer-billed Claude API request**

Three parties take part when a product uses Linked billing: the customer's Claude organization, the developer's back end and Anthropic. The feature suits a product that wants each customer's own organization to pay for the Claude API requests made on that customer's behalf.

The relationship starts with one approval. The customer approves the product's OAuth app a single time, which connects the customer's organization to one of the developer's user profiles, and the developer saves that connection. A user profile is a record in the developer's organization that stands for a customer.

Each later request has these parts:

| Part | What it settles |
| --- | --- |
| Sender | The developer's back end, acting as the developer's own operator service account |
| User profile ID | Whom Anthropic bills |
| Beta header `user-profiles-billing-2026-10-01` | Required only when the request sends `billing_policy` |
| Model | Must be one that Linked billing supports |

The supported models, by family:

- **Fable:** claude-fable-5-2, claude-fable-5-1, claude-fable-5
- **Mythos:** claude-mythos-5-2, claude-mythos-5-1, claude-mythos-5, claude-mythos-preview
- **Opus:** claude-opus-5-6, claude-opus-5-5, claude-opus-5, claude-opus-4-8, claude-opus-4-7, claude-opus-4-6, claude-opus-4-5-20251101
- **Sonnet:** claude-sonnet-5-6, claude-sonnet-5-5, claude-sonnet-5, claude-sonnet-4-6
- **Haiku:** claude-haiku-5-5, claude-haiku-4-5-20251001

All of this describes a beta on the Claude API. Linked billing is part of Claude Platform OAuth, a Beta Service. It is prerelease software whose endpoints, parameters and behavior can change during the beta, and it might not be suitable for production use. It is provided under the developer's agreement with Anthropic, such as the Commercial Terms of Service, together with the Service Specific Terms.